A museum guide chatbot built on Claude gained a few eval points after its developer rewrote the description of an exhibit-lookup tool. Asked why, she has only the higher number to show.

During hill-climbing, in which an app is changed and rerun against a fixed eval, every score delta should be tied to a behavior that explains it. One kind of evidence is a shift in how often the mechanism engaged, such as the lookup tool being called in more cases. Another is specific flips in the traces, the recorded transcripts, where particular cases went from failing to passing.

A gain with no such explanation is as likely noise or a measurement artifact as a real improvement. She compares train traces before and after the rewrite, counts the lookups, and identifies the flipped cases. If nothing accounts for the gain, she distrusts it.